**Q: Quick check on the Anthropic Terraform provider: if I never say where my agent's fetchable links may come from, every origin is allowed?**

Correct. The `anthropic_beta_agent` resource, which describes a Claude Managed Agents agent, has an optional `url_sources` attribute on the `web_fetch` entry under `tools.agent_toolset_20260401.configs`. It sets which sources contribute URLs that the `web_fetch` tool may fetch, and omitting it allows every source.

To narrow the sources, `url_sources` has three optional nested attributes. `user_input` covers URLs in the text of user messages, `client_tool_results` covers the results of custom tools, and `server_tool_results` covers the results of the `web_search` and `web_fetch` tools. Each defaults to "all" and can be "none", and the two tool-result settings also accept an only or except list.